**Q: Inherited a mixed Python and JavaScript codebase with Claude prompt caching that never hits. Give me strings to search for.**

Search whatever code feeds the prompt prefix for these:

- clocks: `datetime.now()`, `time.time()`, `Date.now()`
- unique values: `uuid4()`, `crypto.randomUUID()`, request IDs

Claude prompt caching matches on the exact bytes of the prompt up to each `cache_control` breakpoint. A timestamp in the system prompt makes that prefix different on every request, and so does a unique ID placed early in the content. Neither triggers an error, which is why they are called silent invalidators. For each match, move the value past the last breakpoint, or remove it if the prompt doesn't need it.